**Follow-up message to an existing session, in Python**

*I have an idle session on a self-hosted Claude Managed Agents server. How do I ask it something and print the answer?*

Nest the send call inside an open event stream. A stream delivers only the events that come after it opens, so it has to be open before your message goes out:

```python
import os

from anthropic import Anthropic

client = Anthropic()
session_id = os.environ["SESSION_ID"]

with client.beta.sessions.events.stream(session_id) as stream:
    client.beta.sessions.events.send(
        session_id,
        events=[
            {
                "type": "user.message",
                "content": [{"type": "text", "text": "Which files did you find?"}],
            },
        ],
    )

    for event in stream:
        match event.type:
            case "agent.message":
                for block in event.content:
                    if block.type == "text":
                        print(block.text, end="")
            case "session.error":
                error_message = event.error.message if event.error else "unknown"
                print(f"\n[Error: {error_message}]")
            case "session.status_idle":
                if event.stop_reason.type != "requires_action":
                    break
            case "session.status_terminated":
                break
```

The reply arrives as text blocks in `agent.message` events. This Python SDK loop doesn't reconnect if the server closes the stream.